The `limits.stream_idle_timeout` value, 5 minutes by default, marks how long model gateway buffering can hold a streamed reply in self-hosted Claude Managed Agents before it causes trouble. Past that limit, the server retries until the turn fails. The retries carry a possible cost, because each attempt might be billed. The remedy is to turn off buffering in the gateway or, if that isn't possible, to turn off streaming.